Rule 7.7, as the quote-build skill of the Claude for Manufacturing plugin applies it, governs chamfers and small features. Their timing uses either the effective cutting diameter or the plant's fixed feed, and never the nominal diameter of the tool. The CAM path, which times toolpaths in Fusion, follows it, and the feature path, which calculates cut time from cutting data, handles chamfers by the same rule.